**Conversion guide: turning a long `ant` flag list into a YAML body**

A command for Anthropic's `ant` CLI gets hard to read once it carries several tools. This call creates a Managed Agents agent, a beta resource under the `beta:` prefix:

```sh
ant beta:agents create \
  --name "Research Agent" \
  --model '{id: claude-opus-5-6}' \
  --tool '{type: agent_toolset_20260401, default_config: {permission_policy: {type: auto}}, configs: [{name: web_fetch, enabled: true}, {name: web_search, enabled: true}]}' \
  --tool '{type: custom, name: search_docs, description: Search the docs, input_schema: {type: object, properties: {query: {type: string}}}}'
```

All three kinds of flag appear here. `--name` is a scalar that maps straight to its field. `--model` is structured, so it takes strict JSON or relaxed YAML with unquoted keys. `--tool` is repeatable, like `--event` and `--message`, and each use contributes one array element. The second `--tool` defines a custom tool through `type: custom`, `name`, `description` and `input_schema`.

Moved into a heredoc, with a system prompt added, the definition reads:

```sh
ant beta:agents create <<'YAML'
name: Research Agent
model: claude-opus-5-6
system: |
  You are a research assistant. Cite sources for every claim.
tools:
  - type: agent_toolset_20260401
    default_config: {permission_policy: {type: auto}}
    configs:
      - {name: web_fetch, enabled: true}
      - {name: web_search, enabled: true}
  - {type: custom, name: search_docs, description: Search the docs, input_schema: {type: object, properties: {query: {type: string}}}}
YAML
```

The quotes in `<<'YAML'` switch off shell expansion inside the body. `web_fetch` and `web_search` are on because a research agent needs the web; for other agents, set both to false.

Convert each field completely. `ant` merges the body with any remaining flags, and a flag overrides the same top-level scalar or array. A leftover `--tool` would therefore replace the entire `tools:` list instead of extending it. Delete `--model` too: when an object is set in both places, the winner can depend on the `ant` version.